**If I'm accepted into Anthropic's jailbreak bounty, can I mention it on my résumé, or is the whole thing secret?**

You can mention it. Everyone who joins Anthropic's Model Safety Bug Bounty Program must sign a non-disclosure agreement as a condition of entry, but two things may be disclosed publicly: that the Program exists, and that you take part in it as a selected participant. A résumé line saying you were selected fits within that. Anything further needs express permission, including the jailbreaks you found, the testing questions, details of the classifiers, information about the models tested and who else is participating. Any Program information beyond those two permitted items stays confidential unless you receive that permission.